Chloe, a product manager, wants to try a throwaway script in a Claude Code cloud session. She has no code project to attach and doesn't want to create one only to get past the start screen.

The Claude Code 2.1.318 changelog added a No repository option to cloud sessions. With it, a cloud session can start without picking a repository. The stated condition is the environment: the option is for a cloud session on an Anthropic-hosted environment. Chloe uses an Anthropic-hosted environment, chooses No repository where she would otherwise pick one, and starts the session.